Customer-managed encryption keys (CMEK) affect what the Claude Enterprise Analytics API can report about code changes. To protect the data of an organization that uses them, Anthropic omits some details of Claude Code and Cowork use from usage analytics. Three user activity fields in `claude_code_metrics.core_metrics` are affected: `lines_of_code` (lines added and removed) can be zero, `commit_count` can be zero, and `pull_request_count` can fall short of the true number. A CMEK organization shouldn't gauge its Claude Code or Cowork use by these values.